The WisdomAI harness is one of three roles that the WisdomAI plugin's listing in the Claude marketplace sets apart. Connectors provide access to data. Catalogs and semantic layers provide definitions. The harness, as the listing describes it, is the part that takes both of these, access and definitions, and applies them at runtime when a question is asked.